**Scoping a plant in M3's terms**

Whether work orders come from the ERP or only from the manufacturing execution system (MES) depends, on M3, on `PMS100MI_SearchMO` returning the facility's manufacturing orders. Facilities, warehouses and parts are put to the user, whose defaults may be suggested but not presumed, while `MNS150MI_GetUserData_CurrentUser` supplies company and division. Calls listed in `shared/erp-connectors.md` get one narrowly filtered test each, ending in answers, empty or fails. The reply "Record does not exist" means empty, and a failure is shown with its error as not checked. Claude for Manufacturing's `onboarding` skill follows this procedure for Infor M3.